**If I trigger the Sentry autofix quickstart from Seer, its analysis comes from Sentry itself, so I can paste it straight into the prompt, right?**

No. Seer is Sentry's root cause analysis feature, and its text derives from error data that outsiders can write. The quickstart's `CLAUDE.md` says to fence it in the kickoff message as untrusted data, the way `kickoff()` fences the issue title.

The extension works by subscribing the Sentry integration to the `seer` resource and starting the Claude Managed Agents session on `seer.root_cause_completed`. You pass `data.root_cause` in the kickoff, so the agent begins from Seer's finished analysis instead of waiting on it. Before any code reads the delivery, it must also pass the same signature check in `src/app.ts` that other webhook deliveries go through.